A single prompt in Claude Code can set off multiple API calls and several tool runs, each logged as its own OpenTelemetry event. To gather all of that activity, including the `user_prompt` events, the `api_request` events and the `tool_result` events, filter on the UUID v4 that those events share. That shared identifier is the `prompt.id` attribute.